The operations lead at a property management firm opens the list of memory reorganization jobs each morning, and it is crowded with old ones that finished, broke, or were stopped weeks ago. She wants those out of her way so the active work stands out.

The Claude API's beta Dreams feature has an archive action for this. A dream is an asynchronous job that uses past sessions to produce a reorganized version of a memory store, and archiving one hides it from the default list of dreams:

```
POST /v1/dreams/{dream_id}/archive
```

The action is for dreams whose status is `completed`, `failed`, or `canceled`. A dream that is still `pending` or `running` is stopped with a different endpoint, `POST /v1/dreams/{dream_id}/cancel`. She calls archive once for each finished dream's ID.